**MCP tasks in Claude Code: result retention**

An MCP task is what a Model Context Protocol (MCP) server returns when it answers a Claude Code `tools/call` request with a task handle (`"resultType": "task"`) instead of an immediate result. After such a task finishes, the server should hold its result for one hour at minimum, and for longer when it can. The reason is session resumption. Someone can exit Claude Code while a remote server's task is still running and resume that session later. At that point Claude receives the result only if the server still recognizes the task.